**Q: dcf-model skill: what can I optionally set, and what are the defaults?**

Four optional parameters are accepted by the dcf-model skill in Anthropic's anthropics/financial-services repository, which builds discounted cash flow models. The projection period defaults to 5 years. The terminal growth rate defaults to 2.5-3.0%. You can also give scenario cases, meaning Bear, Base and Bull assumptions for growth and margins. Lastly, you can supply specific inputs for WACC (the weighted average cost of capital) if you are not using CAPM, the capital asset pricing model. These sit alongside the required inputs, which are a ticker or company name and revenue growth assumptions.